A rule that covers many channels is a way to attach a Claude Tag Bundle (a named set of access such as connectors and repositories) to Slack channels by name. The Claude Tag API, in beta for Claude Enterprise organizations only, doesn't show this attachment in the Bundle's targets list, which holds attachments to channels and workspaces. To account for rule-based attachments, an audit has to include a check in claude.ai.